A freelance consultant named Tomás is tired of exporting spreadsheets from a client's ad accounts and pasting them into chat, only to find the numbers are already a day stale. He asks whether Claude can work from current account data instead.

The HireOtto Marketing Skills plugin answers this by working with live, authorized data. The data reaches Claude through MCP connectors that HireOtto hosts. With the plugin, a user can review five things: campaign performance, budget pacing, account health, organic rankings and conversion tracking.

For Tomás, that means adding HireOtto Marketing Skills from the Claude marketplace and running those reviews through HireOtto's hosted connectors, against account data that has been authorized, rather than against an exported file.